**Every repository in** is an option in the repository dialog of a Claude Tag bundle. Selected for a GitHub account, it grants all repositories in that account's Claude GitHub App installation, and the grant extends to repositories added later. It takes an extra confirmation: after clicking **Add**, the admin confirms with **Connect all**. The dialog opens from **What's in it > Add > Repository** on the bundle's page. Repositories covered this way are always **Read and write**.